**`has_more` and `next_page` in pagination**

`has_more` and `next_page` are the pagination fields in the response of the Claude API's List Compliance Role Permissions endpoint. `has_more` is a boolean that reports whether more records exist beyond the current result set. `next_page` holds the token for retrieving the following page, or null, and that token is passed as the `page` parameter of the next request. The example response shows these values:

```json
"has_more": true,
"next_page": "cGFnZV90b2tlbl9leGFtcGxlXzE3MzQ1Njc4OTA="
```